OpenAI SDK compatibility has no model restriction: it is available on every Claude model. On the Claude API it is listed under the Messages API, with the status Available and coverage of all models. The feature lets an official OpenAI SDK call Claude after the base URL, API key and model name are changed. It is intended primarily for testing and comparing model capabilities, and for most use cases it is not considered a long-term or production-ready solution.